Your attempt to connect a Google Cloud Storage bucket is rejected by the Admin API, and you want the error code. Where to look depends on the client you chose for this Enterprise Frontier Safeguards (beta) customer-owned storage setup on Claude Platform. From the `ant` CLI, read the printed output, which is the full response body. From a Python, TypeScript, C#, Go, Java, PHP or Ruby SDK call, read the error's text, which contains that body. Rust programs use `error_code()` on the API error, as their error text lacks the body. Within the body, the field is `error.details.error_code`.